**Briefing: Three Fund Admin Skills for Month-End Close**

The Fund Admin plugin, found in the Claude plugin marketplace at claude.com/marketplace/plugins/fund-admin, offers fund administration and finance ops skills. Its coverage runs from general ledger (GL) reconciliation and break tracing through accruals, roll-forwards and variance commentary to net asset value (NAV) tie-out. This briefing covers the three skills that produce schedules or commentary for month-end close.

**Accruals.** The `accrual-schedule` skill builds the period-end accrual schedule during month-end close. Every accrual gets the same three-part treatment: the skill computes the entry, cites the support and drafts the journal entry (JE). One limit matters here. The JE is a draft for controller approval, not a posting.

**Balance movements.** For a balance-sheet account, `roll-forward` builds a roll-forward schedule, which shows how the account moved from its opening figure to its closing figure. The schedule follows this relationship: beginning balance plus activity less reversals equals ending balance. Each of those components is tied to the GL. The skill is used for month-end close packages.

**Explanations of change.** The `variance-commentary` skill writes flux commentary, meaning a written explanation of why a line moved. It covers every profit and loss (P&L) line and every balance-sheet line that is over threshold. Each such line is compared two ways, current against prior period and current against budget, and the driver is explained from the underlying activity. This skill is also used for month-end close.